**Q: Which headers do I need so that a system message can bring in a whole MCP toolset? I have `inline-tools-2026-09-15` and the older `mcp-client-2025-11-20`.**

Keep the first and swap the second. `inline-tools-2026-09-15` lets an appended `role: "system"` message define tools through a `tool_addition` block. For the `definition` in that block to be an `mcp_toolset` for an MCP connector server, add `mcp-client-2026-09-15`. It goes in place of `mcp-client-2025-11-20` and includes it, so drop the 2025 header.

The toolset goes in the message, while the server's connection details remain in `mcp_servers`. Both headers are betas, and `mcp-client-2026-09-15` is available on the Claude API and on Claude Models on Google Cloud (Anthropic managed). Expect responses that fetched a server's tool list to start with `mcp_tool_listing` blocks, which code reading `content[0]` must skip.